**My pet peeves with slides are default fonts and text running off the edge. Can I head those off when Claude builds a deck?**

Put design direction in the prompt. You can describe the tone that suits the audience, ask for premium typography rather than default fonts, specify brand colors, and request layout safeguards. For a proposal aimed at hospital executives, you might write:

```
Design direction: clean and professional, but not sterile. Modern and approachable, still appropriate for hospital executives. Use premium typography (not default fonts) and our brand colors from the logo I'm uploading. Size text conservatively so nothing gets cut off, and verify that no elements overlap.
```

The last sentence addresses the clipping problem and also asks Claude to check the slides for overlapping elements.